**Migration Note: Moving an Activity Feed Reader from Time Windows to a Cursor**

This note covers replacing a scheduled window poller for the Compliance API Activity Feed with cursor-driven incremental reads, in which the client saves a cursor from one response and passes it on the next request.

**Why move.** The cursor pattern is the one to choose for the lowest latency between an activity occurring and its ingestion. It also avoids re-reading pages that were already drained.

**New dependency.** The reader needs a durable place to keep the cursor between runs. Store the value exactly as received. Cursors are opaque strings, and nothing in the code may parse them.

**What stays the same.** The call is still a GET to the same URL, with the key in `x-api-key` and `anthropic-version: 2026-10-21`. The key, whether a Compliance Access Key or an Admin API key, still needs `read:compliance_activities`.

```bash
# before_id is the first_id from a previous response
curl --fail-with-body -sS -G \
  "https://api.anthropic.com/v1/compliance/activities" \
  -H "x-api-key: $ANTHROPIC_COMPLIANCE_ACCESS_KEY" \
  -H "anthropic-version: 2026-10-21" \
  --data-urlencode "limit=5000" \
  --data-urlencode "before_id=activity_01DeFgHjKmNpQrStUvWxYzAb"
```

Keep paging until `has_more` is `false`, and only then persist the final response's `first_id` for the next run.

**Rate limit during cutover.** If the old and new readers run side by side, their requests add up. The limit is 600 requests per minute per parent organization, shared across all keys, all linked organizations and all `/v1/compliance/*` endpoints. Giving the new reader a key of its own creates no extra capacity.